**Q: One run gives me several result messages. How do I order them, and how can I spot the ones that came from a slash command where the model never ran? I'm using the TypeScript Claude Agent SDK.**

Two fields added in version 0.3.268 of the TypeScript Claude Agent SDK answer this.

`result_index` appears on result messages and gives the result's position in delivery order within the run. Counting starts from 0, so the first result delivered has index 0 and the second has index 1.

`local_command` appears on the result message of a turn that ran a slash command without entering the model loop. Its value is the command's name, so it tells you both that the turn skipped the model loop and which command was run.